A university librarian named Helen runs a prototype that answers questions about archive holdings. Her script calls an embedding search, then a keyword search, and prints two lists side by side. She wants one list instead.

The component for this job is the `Retriever` class in the multi-index RAG pipeline taught in the Claude Academy course on Claude with Google Cloud's Vertex AI. The `Retriever` acts as a coordinator with three steps. It forwards the user's query to each index, such as `VectorIndex` for semantic search and `BM25Index` for lexical search. It collects the results that each index returns. It then merges them into a single ranked list, using Reciprocal Rank Fusion, a method based on each result's rank position.

Helen's script sends a question to the `Retriever`'s `search()` method once and receives one ordered list of text chunks.